**Q: A colleague told me Anthropic's buying agent will steer a small team to the Team plan rather than push Enterprise. True?**

Your colleague is right that this often happens. Carl Johnson, a sales development leader at Anthropic, wrote on September 30, 2026 that the buying agent, a Claude-powered chat agent that recommends plans, often points small teams to the Team plan instead of Enterprise, because that is the right answer for them in some cases. Anthropic's sales team decided that this behavior is a feature. Its reasoning was that a buyer who lands on the right plan instead of being upsold is more likely to stay and have a better experience.